**Shutting down a desktop without cutting off a tool call**

Disconnecting from the desktop while one of Claude's computer use calls is still running on it is avoidable with the right ordering. Let the toolset's own shutdown finish, then close your display connection. In the beta computer toolset, that means a `BetaAbstractComputerToolset20260801` subclass starts its `close()` override with `await super.close()` in the TypeScript SDK, or `super().close()` in the Python SDK. The Python form, where `self.display` is your desktop wrapper, looks like this:

```python
def close(self) -> None:
    super().close()  # first
    self.display.close()
```